The `type` property of each item in an MCP tool result's `content` field says what kind of unstructured content the item holds. Version 2026-07-28 of the Model Context Protocol (MCP) specification describes five content types, and one result can combine several of them:

- `"type": "text"` marks text.
- `"type": "image"` marks an image.
- `"type": "audio"` marks audio.
- `"type": "resource_link"` marks a link to a resource.
- `"type": "resource"` marks an embedded resource.